Saved session transcripts can feed an eval set, according to Anthropic's article "The path to an AI-native SDLC." A team that saves transcripts can point Claude at them and ask how engineers actually used the skill or workflow it wants to evaluate. Claude can pull out the tasks people gave it, the places where they corrected it, and which models, settings and costs were involved. The corrections make good test cases. Evals, in the article's definition, are test cases that define correct results for a team.